# Self-check: true or false on Claude Compliance API access errors

Decide on each statement before reading the answer beneath it.

**1. Forgetting to send an API key produces a 401.**
False on most endpoints. With no key, or with a key that is neither a Compliance Access Key (`sk-ant-api01-...`) nor an Admin API key (`sk-ant-admin01-...`), the reply is a 404 (Request not authenticated). The organization settings and Security posture endpoints are excluded from that rule.

**2. Reading a flagged message always requires an API key.**
False. If the read sends an access token, no key is needed. A token that is invalid, expired or revoked leads to a 401.

**3. A single scope can satisfy every read endpoint.**
True. `read:org_audit` is that scope, which is why the `Needed one of:` list in any read endpoint's 403 message names it. It is read-only.

**4. Any Console Admin API key can request Safety Cases.**
False. The key has to be created while the Safety Cases API is available to your organization, and one created before then is met with a 403.

**5. The same explanation covers a 403 on a flagged message read.**
False. That error can come from other causes and can carry different messages.

**6. A 403 on a delete proves the key lacks a scope.**
False for project and file deletes on a project in the new projects experience. Organization settings can refuse such a delete with a 403 unrelated to scope. The response usually includes an error code, which the Compliance API places in `error.details.error_code`.